Route setters at a climbing gym post notes such as "new yellow V4 on the cave wall, up since Tuesday." The gym's app asks Claude to summarize each note, then splits the reply on commas and hopes that the grade lands in the second slot.

Structured outputs replace the splitting. The developer sends a JSON schema with the Claude API request, and Claude's response follows it, so loose text becomes fields that code can read. With the Anthropic Python SDK, a Pydantic model describes the fields:

```python
class Route(BaseModel):
    color: str
    grade: str
    wall: str


response = client.messages.parse(
    model="claude-opus-5-6",
    max_tokens=4096,
    output_format=Route,
    messages=[{"role": "user", "content": f"Extract route data from: {note}"}],
)

print(response.parsed_output)
```

Here `client` is `anthropic.Anthropic()`, `BaseModel` comes from `pydantic`, and `note` holds the setter's text. The grade is now identified by its field name instead of its position in a sentence.